The installation credential for a radio station's playlist-server link sat in a shared chat for a day before the administrator cancelled it. The engineer wonders whether anything done with it could have outlasted the cancellation.

It could. On a Claude Enterprise MCP tunnel, the holder of a setup token can add or revoke a certificate authority (CA) until the token is revoked or expires, and a CA added that way remains on the tunnel after revocation.

The follow-up is a fingerprint comparison. The engineer prints the CA fingerprint of each install of the tunnel, and an Owner checks them against the **Certificates** list on the tunnel's page in claude.ai. If the station's outbound traffic passes through a forward proxy with a CA of its own, that CA shouldn't be expected in the comparison.